A code-migration agent displays a transcript, and its team wants Claude's reasoning between tool calls in a collapsible pane apart from ordinary text. They need to know on which models that reasoning reliably arrives in its own block type.

In the Claude API, reasoning between tool calls always appears in thinking blocks on these models:

- Claude Fable 5.2, Claude Fable 5.1 and Claude Fable 5
- Claude Mythos 5.2, Claude Mythos 5.1, Claude Mythos 5 and Claude Mythos Preview
- Claude Opus 5.6, Claude Opus 5.5, Claude Opus 5, Claude Opus 4.8 and Claude Opus 4.7
- Claude Sonnet 5.6 and Claude Sonnet 5.5

On `claude-opus-5-6`, for instance, the pane can be fed from thinking blocks. The statement concerns where reasoning lands. A request that only processes tool results can still skip thinking, so the pane may be empty for some steps.